**Practice problems: counting browser use models across platforms**

These exercises concern Claude's browser use tool, the `browser_toolset_20260801` client toolset that lets Claude work with webpages in your own browser, when it is called through the Messages API.

**Given.** Amazon Bedrock (bedrock-runtime) lists these models for the tool:

| Family | Versions |
| --- | --- |
| Claude Fable | 5.2, 5.1, 5 |
| Claude Mythos | 5.2, 5.1 |
| Claude Opus | 5.6, 5.5, 5, 4.8 |
| Claude Sonnet | 5.6, 5.5, 5 |
| Claude Haiku | 5.5 |

**Problem 1.** How many models is that?

*Solution.* Adding the rows gives 3 + 2 + 4 + 3 + 1 = 13.

**Problem 2.** Claude Platform on AWS lists 11 models. Which row of the table accounts for the gap?

*Solution.* The Mythos row does. Claude Mythos 5.2 and Claude Mythos 5.1 appear on bedrock-runtime and are absent from Claude Platform on AWS. Every other entry matches between the two platforms.

**Problem 3.** Microsoft Foundry (hosted on Azure) lists 7 models. Name what it lacks relative to Claude Platform on AWS.

*Solution.* It lacks four models: Claude Opus 5.6 and the three Fable versions, Claude Fable 5.2, Claude Fable 5.1, and Claude Fable 5. That matches 11 − 4 = 7.

**Problem 4.** An agent uses the tool with Claude Mythos 5.1 on bedrock-runtime. Is the same pairing listed on the other two platforms?

*Solution.* It is not listed on either. The totals of 13, 11, and 7 reflect that browser use support is stated per platform, so each platform and model pair needs its own check.